**Every night our PHP worker sends Claude a scratch file that's only useful for one run. Is there a "temporary" option, or do uploads always hang around?**

There is one, and you choose it when you upload. With the Claude Files API in the Anthropic PHP SDK (0.43.0 or later, no beta header), add `expiresInSeconds` to `$client->files->upload()`:

```php
use Anthropic\Core\FileParam;

$scratch = $client->files->upload(
    file: FileParam::fromString($content, 'scratch.txt', contentType: 'text/plain'),
    expiresInSeconds: 3600,
);
```

Two caveats apply. Once the file has expired, any message that references it fails, so leave enough time for the last request of the run that needs it. Expiry also does not guarantee that the data is deleted.